The beta `mid-conversation-tool-changes-2026-07-01` provides the `tool_addition` block, which announces a tool partway through a Claude conversation. A plain addition to `tools` counts as an edit for the preserved-thinking check, so a file-reading tool is appended with `defer_loading: true` and then announced with that block.

```
anthropic-beta: mid-conversation-tool-changes-2026-07-01
```

The method needs a non-deferred tool already in `tools`. Lacking one, add a regular tool in the same request that moves the file's text and deletes all earlier `thinking` and `redacted_thinking` blocks.